# Cost note: estimating the spend of a recurring agent

A scheduled deployment in Claude Managed Agents (beta) starts a new agent session each time its schedule fires, so a cost estimate has to consider the limit on one run and the number of runs.

**The cap applies to each run.** The optional `budget` object (`Budget` in C# and Go) is copied onto every session the deployment starts. It is not a running total across runs. Amounts are in cents, so `"2000"` allows up to about $20 USD on every run, and seven daily runs could together spend about $140. A session pauses with `budget_reached` when its own list cost reaches the cap.

**Setting it.** The object has the same shape as a session budget and is accepted on create or on update. In the Python SDK:

```python
client.beta.deployments.update(
    deployment.id,
    budget={
        "type": "limit",
        "max_list_cost": {"amount": "2000", "currency": "USD"},  # cents: $20
    },
)
```

Only runs that start after this call get the new figure. A session in progress holds on to the cap it began with, and that cap is changed through the session itself.

**Async tools belong in the estimate.** Setting `async_tools` to `{"type": "enabled"}` on create or update runs the deployment's sessions with async tools, which can add runtime and token costs to every run. The field is `asyncTools` in Java and PHP and `AsyncTools` in C# and Go. The API checks the agent's models when async tools are turned on, and again when the agent is changed while they are on. If a model lacks support for them, the request fails with a 400 error.